The Claude Code terminal plugin installer presents three scope options after you review a plugin:

- **Install for you (user scope)** gives you the plugin in every project on this machine.
- **Install for all collaborators on this repository (project scope)** enables it for everyone who works in the repository.
- **Install for you, in this repo only (local scope)** gives it to you in this repository only.

Once you pick one, Claude Code installs the plugin and prints an install summary.